**Decision guide: conditional instructions in Sections 5.5 and 6 of the NIH/FDA protocol template**

Several instructions in the clinical trial protocol template that comes with Anthropic's Clinical Trial Protocol skill (anthropics/healthcare GitHub repository) depend on the features of the trial. The questions below identify which ones apply. Protocols generated by the skill are preliminary and require professional consultation.

**Does the study require long-term participation?**
If so, consider describing how retention will be enhanced, in Section 5.5 or the manual of procedures. The template's examples are visit reminders, incentives for visit attendance and multiple methods of contacting participants.

**Will participants be compensated or given incentives, such as vouchers or gift cards?**
If so, describe the amount, form and timing in relation to study activities, covering both financial and non-financial incentives. Name the recipient if it is not the participant. For minors, state whether the minor or the parent/guardian receives the incentive. For incapacitated adults, state whether payment goes to the participant or to a legally authorized representative or guardian.

**Is any participant a member of a vulnerable population?**
If so, the regulations protecting that population apply, even when it is not the target population. A participant who becomes a prisoner partway through the study is the template's example.

**Does the tested product already have a marketing authorization?**
It still counts as a study intervention if the trial uses it for an unapproved indication, uses it to learn more about an approved use, or uses or assembles (formulates or packages) it differently from the approved form.

**Are multiple interventions being evaluated?**
If so, distinguish each product clearly in Section 6.1 (Study Intervention(s) Administration) and Section 6.2 (Preparation/Handling/Storage/Accountability). Address the placebo or control in each part, describing its handling separately if it differs or stating that it is the same. Mark irrelevant parts as not applicable.